**Q: What does the output of `/kb-article` in Anthropic's customer-support plugin look like?**

The skill has Claude present the knowledge base draft under a "KB Article Draft" heading with five metadata fields:

```
## KB Article Draft

**Title:** [Article title]
**Type:** [How-to / Troubleshooting / FAQ / Known Issue / Reference]
**Category:** [Product area or topic]
**Tags:** [Searchable tags]
**Audience:** [All users / Admins / Developers / Specific plan]
```

The full article follows. After it comes a "Publishing Notes" block listing the source (a ticket number, customer conversation, or internal discussion), any existing articles to update if the content overlaps, who should review it if technical accuracy needs verification (a subject-matter expert, abbreviated SME, or a team), and a suggested review date for revisiting accuracy.